The `user` field of a project in the Claude Compliance API holds information about the project's creator. As an object it has two strings: `id`, the user identifier in the form of a tagged ID, and `email_address`. The field is null if the creator's account has been deleted, or if the creator is no longer a member of an organization the key may read.